# Will the agent's memory survive the switch? A conversation

Two engineers are discussing a support agent built on Claude Managed Agents (beta). It uses memory stores, and it runs in a cloud environment, meaning that Anthropic runs its sandbox. They are considering a self-hosted sandbox, in which their own worker program runs the bash and file tools.

**Priya:** If we self-host, what follows us over?

**Tomás:** The agent definition, our skills, our MCP servers, and the credentials our application already uses, whether those are an API key, AWS credentials or Google Cloud credentials. Memory stores normally come along as well.

**Priya:** Normally?

**Tomás:** There's an exception for Claude Platform on AWS and Claude Models on Google Cloud (Anthropic managed). On those two, a session can use memory stores only when it runs in a cloud environment, so they don't carry over to a self-hosted sandbox.

**Priya:** We're on Claude Platform on AWS. Is that because AWS runs the service?

**Tomás:** AWS doesn't run it there. Anthropic operates the service on both of those platforms. Amazon Bedrock is the one that AWS operates.

**Priya:** Then could we stay in the cloud environment, keep memory, and use an MCP tunnel to reach our private wiki server?

**Tomás:** Staying in the cloud environment does keep memory stores usable. The tunnel is out, though. MCP tunnels exist only on the Claude API, and that holds whichever environment we pick. Even on the Claude API they're in research preview and need an access request.

**Priya:** So on our platform, memory stores mean a cloud environment, and neither option gives us a tunnel.